**Q: My event handling can be slow. How does the Zoom plugin's webhook example avoid keeping Zoom waiting?**

It replies before doing the work. The production server in the Zoom plugin's `webhook-server.md` example (anthropics/knowledge-work-plugins, `partner-built` folder) passes each event whose signature has been verified to `handleEvent(event, payload)` inside `setImmediate(...)`, so the handling runs asynchronously. A `.catch` on that call logs any error. Right after scheduling it, the route sends an empty 200 response, which gives Zoom its answer within 3 seconds.

```javascript
// Handle event asynchronously
setImmediate(() => {
  handleEvent(event, payload).catch(error => {
    console.error('Error handling event:', error);
  });
});

// Respond immediately (within 3 seconds)
res.status(200).send();
```